**Q: What happens in Claude for Manufacturing if the Open work page has a newer version when a skill tries to publish it?**

If the publish is refused for that reason, the skill is told never to force it. It re-reads the page, runs the `install` command of `plant_setup.py` on it, re-runs only this run's `put` (the command that changes one block or entry) and publishes again. After two refusals it stops and prints the block, marked not saved.

The wording in the reply is controlled too. A skill says "saved to your Open work page" only after the `saved` check returned `ok: true` in that run. Otherwise it prints the block, and the form, in the reply, marked *Not saved to your Open work page: [reason]*.